# Design note: previews for a terminal assistant

**Context.** We are building a command-line assistant on the TypeScript Claude Agent SDK. It needs to show Claude's clarifying questions, delivered as `AskUserQuestion` tool calls, and some of them concern layouts that users want to see.

**Question flow.** Our `canUseTool` callback checks the tool name and sends `"AskUserQuestion"` calls to a dedicated handler. The handler prints each question's `header` and `question`, followed by numbered options showing `label` and `description`, then reads a line. A number selects that option's label. Comma-separated numbers on a `multiSelect` question yield several labels joined with `", "`. Anything else counts as free text and is used as typed. The handler returns the original `questions` together with the `answers` mapping from question text to value.

**Preview format.** The option `toolConfig.askUserQuestion.previewFormat` adds a `preview` mockup to options, and it accepts two values.

- `"html"`: configured as `toolConfig: { askUserQuestion: { previewFormat: "html" } }` beside `canUseTool`, it makes `input.questions[].options[].preview` an HTML string or `undefined`. This suits an interface that can render markup.
- `"markdown"`: `preview` holds ASCII art and fenced code blocks, which we can print as text.

**Decision.** We use `"markdown"`.

```typescript
query({
  prompt: "Help me choose a card layout",
  options: {
    toolConfig: { askUserQuestion: { previewFormat: "markdown" } },
    canUseTool: async (toolName, input) => {
      if (toolName === "AskUserQuestion") return handleAskUserQuestion(input);
      return promptForApproval(toolName, input);
    }
  }
});
```

`handleAskUserQuestion` and `promptForApproval` are our own functions.

**Consequence.** The format holds for every question in the session, so the handler needs only one preview renderer. It prints a preview beneath an option when the field is defined and skips it otherwise.